**Four error codes behind a 403 on a Bundle's domain list**

Sunita is building an admin console that shows which hosts each Claude Tag Bundle allows or blocks. Her first draft displays "Forbidden" for every 403, and support staff cannot tell one case from another.

List Bundle Domains, the beta Claude API endpoint at `GET /v1/organizations/claude_tag/bundles/{bundle_id}/domains`, can return four specific error codes. Every one of them arrives with HTTP status 403:

- `api_key_scope_missing`
- `claude_tag_writes_not_enabled`
- `compliance_configuration_restricted`
- `organization_level_scoped_api_key_required`

Each code is the value of `error.details.error_code` in the response body. Sunita reads that field and shows the exact code beside the failure message. She includes `claude_tag_writes_not_enabled` even though her request is a `GET`, because it is among the four listed for this endpoint. A default case covers the general HTTP errors, which the endpoint can also return.